The Basic Configuration template is the first of the examples in the plugin-settings skill, part of the plugin-dev toolkit for Claude Code plugins. It is a file at `.claude/my-plugin.local.md` whose YAML frontmatter contains only two keys, `enabled: true` and `mode: standard`. A short markdown description comes after the closing `---` line.

```markdown
---
enabled: true
mode: standard
---

# My Plugin Configuration

Plugin is active in standard mode.
```